A token endpoint entry in `mcp.allowed_hostnames` lets a self-hosted Claude Managed Agents server renew OAuth access to a Model Context Protocol (MCP) server. `mcp.allowed_hostnames` is the allowlist in the settings file, and the token endpoint's hostname must appear there exactly. For a token endpoint hosted at `auth.example.com`, the list looks like this:

```yaml
mcp:
  allowed_hostnames:
    - mcp.example.com
    - auth.example.com
```

If the endpoint's hostname is absent, the refresh can't happen, and the agent is cut off from that MCP server once its current access token expires.